Small per-step differences in reliability compound into large differences in success rate when a workflow is long. Reading an email, finding the contact in a CRM, drafting a reply, checking a calendar and updating a spreadsheet can add up to dozens or hundreds of tool calls for one task. Anthropic's case study makes this point about the agents in Tasklet, a cloud automation product built on Claude.